**`${CLAUDE_PLUGIN_ROOT}` and the version cache**

`${CLAUDE_PLUGIN_ROOT}` points at the directory that holds an installed version of a Claude Code marketplace plugin:

```
cache/<marketplace>/<plugin>/<version>/
```

The path is relative to the plugins root, which is `~/.claude/plugins` unless `CLAUDE_CODE_PLUGIN_CACHE_DIR` is set. Here `<plugin>` is the name of the marketplace entry and `<version>` is the resolved version. Each installed version gets its own directory, so the variable's path changes with every version. Plugins that load in place differ: for a relative-path plugin in a marketplace added from a local path, the variable points at the source directory.